**Doesn't `client.Files.Download` just give me a `[]byte`? I tried passing its result to `os.WriteFile` while saving Managed Agents session files.**

It returns a response, not bytes. In the Anthropic Go SDK, the file content is in the response's `Body`, and the caller does the rest in four steps: read it with `io.ReadAll(resp.Body)`, call `resp.Body.Close()`, check the read error, and then write the bytes to disk. Closing before the error check means the body is closed even when the read failed. In the code, `f` is a file from the session's listing, and its `Downloadable` field must be true, because the download otherwise fails with a 400.

```go
resp, err := client.Files.Download(ctx, f.ID, anthropic.FileDownloadParams{})
if err != nil {
    panic(err)
}
data, err := io.ReadAll(resp.Body)
resp.Body.Close()
if err != nil {
    panic(err)
}
if err := os.WriteFile(filepath.Join(outDir, f.ID), data, 0o644); err != nil {
    panic(err)
}
```